**Listen first, then send: Claude Managed Agents runtime code**

A client follows what a hosted agent is doing by reading events: status changes, tool calls that need an answer, and usage. In Claude Managed Agents that reading channel, the event stream, should already be open when the agent gets its first instruction. For a support agent that answers a stream of questions, the code creates the session, opens the stream, and only then sends `user.message`. The order is unchanged when the kickoff is `user.define_outcome` with a rubric.